**Q: Do high schoolers have to address an opposing view when they write their explanation in a `k12-lesson-plan-creation` science lesson? I heard that's mandatory.**

You heard correctly. In the grades 9–12 Explanation/Modeling phase of Anthropic's `k12-lesson-plan-creation` skill, students must acknowledge a counterclaim or an alternative model. The phase lasts 15 minutes and consists of sustained written explanation or formal model construction, using the Science and Engineering Practices at full sophistication. Students might develop a mathematical model, construct a scientific explanation that cites quantitative evidence, or design a solution with an engineering justification. It comes after the Scientific Argumentation phase, in which competing explanations or models are surfaced and evaluated.